**Reaching a team's Notion workspace from Claude Code**

A team that keeps its pages and databases in Notion can have that workspace available directly inside Claude Code. A single plugin supplies the connection by bundling the Notion MCP server with Notion Skills. That bundle is the Notion plugin, a Claude Code plugin found in the Claude marketplace on claude.com.